**So I've rewritten what my Claude skill produced and my version is clearly better. How do I get that improvement back into the skill itself, so I'm not fixing the same things every time?**

Return to the chat where you ran the test and give Claude your edited version there. A skill is a set of written instructions that Claude opens when a job matches it, so the question to ask is how those instructions should change. A prompt like this works, with your text in place of the bracket:

```
This is a better version of it:

[your improved version]

What would you change about the instructions in the skill in order to do this more reliably?
```

After Claude answers, ask it to make the changes and show you the instructions.